**Input validation for the text editor tool**

Input validation is one of the duties of an application that implements the Claude API text editor tool (`str_replace_based_edit_tool`). Claude's tool calls carry an `input` object with values such as `command`, `path`, `old_str`, `new_str`, `file_text` and `insert_line`, depending on the command. The implementation should validate all of them, with the aim of preventing unintended changes to files.